**Q: So I found a feature in the Zoom Electron Meeting SDK docs that does just what I want. Can I call it and expect it to work for everyone, or do I need to be more careful than that?**

More care is needed. The Zoom plugin for Claude, in its Electron Meeting SDK troubleshooting page "Deprecated and Contradictions", observes that multiple module docs include "not supported" notes. Whether such a note applies depends on the platform, the account or the meeting context, so a documented feature may be unavailable in some situations. The plugin recommends gating feature use with runtime capability checks, which means testing while the app runs whether the feature is available before using it, and failing gracefully when it is not.